Tokens from Idira at a golf-course booking company are valid for 90 minutes, a number someone chose long ago. A developer about to link the tee-time assistant to the Claude API wonders whether that setting matters.

It does. Idira Secure Workload Access (SWA) issues JWT-SVIDs, short-lived tokens that carry a workload's SPIFFE ID, and Workload Identity Federation exchanges them for Anthropic access tokens. By default, Anthropic rejects any JWT-SVID that lasts longer than 3600 seconds. Ninety minutes is 5400 seconds, so these tokens would be refused under the default.

The lifetime is controlled by `jwt.token_ttl` on the SWA trust domain. The developer should get it set to `3600` seconds or less before configuring federation in the Claude Console. Exactly `3600` is acceptable, and so is any shorter value.